**Q: Before we move to Claude Sonnet 5.6, I'd rather not hand-review every spot that builds a Messages API request. Can tooling find what would invalidate thinking blocks?**

Claude Code can check it for you. Run `claude update`, then enter this prompt in the repository that builds your requests:

```text
/claude-api preserved-thinking-migration
```

The code to fix is anything that changes `system`, `tools`, or an earlier message between requests. On models with preserved thinking, including Claude Sonnet 5.6, a thinking block (reasoning sent back from an earlier turn) is tied to that preceding content. Changing it fails the prefix check, and the request can get a 400 error. With a different coding agent, give it Anthropic's guidance on changing tools or instructions without failing the prefix check, and ask for the same fixes.